**Delivering updated information partway through a Claude conversation**

An app needs to give Claude revised reference material in the middle of a chat, and its Messages API requests return thinking blocks from previous turns. Rewriting the earlier text in place can cause the request to fail with a 400 error. The recommended route is to leave prior content unedited and put the revision in a new message. This risk and this advice apply to Claude models with preserved thinking.